How does the session's agent learn what its background program of many agents accomplished? In Claude Managed Agents (beta), it is given a turn for reading the outcome, and from there it may reply to you or launch a further run. Cases exist where this turn is delayed or never arrives, so it isn't guaranteed. What prompts the turn is the end of the workflow run.